A revenue operations manager at a software company wants to know whether putting an AI agent in front of a contact form actually helps the reps behind it. Anthropic's own experience offers one data point. In an article dated September 30, 2026, Carl Johnson, a sales development leader at Anthropic, described a buying agent that his team built on Claude Managed Agents (beta), a platform that runs the agent loop, sessions and hosting. The agent chats with prospects and passes larger or more complex deals to a rep.

Johnson named the effect on reps as the most impactful change. Reps got more informed leads, converted leads to sales opportunities more often than with the old contact form, and closed about five days faster. He put the conversion rate at more than twice that of leads from the old form.